After Claude reviews a GitHub pull request with Code Review (Team and Enterprise plans), the author sees the findings as inline comments attached to the lines they concern. The findings are ranked by severity, and the review body carries a summary. They also appear in the details of a check run on the pull request, which is named **Claude Code Review**.